Developers who sign their Amazon Bedrock requests under an IAM identity do not have to adopt API keys when they migrate to Claude Platform on AWS. The base URL and model IDs change, and requests are signed for the service name `aws-external-anthropic`, but the existing authentication method is still available. That method is AWS IAM with SigV4.